A sandbox that does not start can cause the request itself to fail in a Claude Managed Agents session on Amazon Bedrock that has neither an S3 resource nor an S3 skills folder. In such a session the call can wait for the sandbox before it returns. The operation in question is Send Events, sent as `POST /anthropic/v1/sessions/{session_id}/events`.